The default lifetime of a Claude prompt cache entry is 5 minutes. Prompt caching stores a prefix of your prompt so that later API requests can resume from it, and those requests need to arrive while the entry is still alive. For that reason, the spacing between calls belongs on the checklist whenever caching behaves unexpectedly. Anthropic also offers a 1-hour cache duration for applications that find 5 minutes too short, and the longer duration comes at additional cost.